**Out of the tunnel, still showing old progress**

A record label's royalty manager follows a catalog audit on her phone. The train enters a tunnel, the app reconnects afterward, and the screen stays stuck on a step that finished minutes ago.

The audit is a workflow run in Claude Managed Agents (beta), a background execution of an agent-written program that directs other agents. The session's event stream has no replay: a fresh connection delivers only the events emitted after it opened. Whatever happened in the tunnel has to be fetched separately.

On reconnect, the app lists the session's past events with a `types` filter, giving one entry for each event type it needs, such as `workflow_run.status_ended` and `workflow_run.phase_started`. The filter's name depends on the client: `types[]` in curl, `--type` in the CLI, and `Types` in C# and Go.